Role-based bundles are the later stage in how an enterprise organizes Agent Skills, the directories of instructions (a `SKILL.md` file plus any bundled files) that Claude uses. Teams are encouraged to begin with narrow Skills tied to one workflow each, for example `formatting-sales-reports`, `querying-pipeline-data`, and `updating-crm-records`, rather than with broad, multipurpose Skills. Related Skills are consolidated into bundles for a role once patterns have emerged across the organization.